The sec-default mod, Claude Code's built-in security default for organizations, hooks `tool.list` to guard the session's tool pool, and that hook can itself run out of time. When it does, the engine answers without it for that turn and asks again at the next. A managed deny rule holds either way, because the engine applies it.